`CLAUDE_CODE_MCP_SERVER_NAME` is an environment variable that is normally set when Claude Desktop on 3P runs the `envHelper` script of a `stdio` entry in `managedMcpServers`. It holds the entry's `name`, which lets one script serve several local MCP servers. The script should wrap the variable in double quotes, compare it against the names it expects, and never pass it to another command.

```sh
#!/bin/sh
case "$CLAUDE_CODE_MCP_SERVER_NAME" in
  tickets) echo '{"REGION":"eu"}' ;;
  wiki) echo '{}' ;;
  *) exit 1 ;;
esac
```